Priya, a backend developer at a logistics company, knows several prompting tricks individually. Her trouble is that the prompts her product needs are long and messy, and she cannot see how to combine the tricks into one working prompt.

Anthropic has a course aimed at this gap. "Real world prompting" lives in the GitHub repository anthropics/courses, in the `real_world_prompting` folder. Across five lessons, it teaches how to incorporate key prompting techniques into complex, real world prompts, which is the step Priya is missing. It is the third of the repository's five courses in Anthropic's suggested order. To begin, she opens `real_world_prompting/README.md` in anthropics/courses and follows its table of contents, starting with the first lesson, "Prompting recap".